**Reviewing a teammate's agent config. Its MCP server entry has an `auth` field, and she plans to declare the server per session. Is that right for grant-based access?**

Both need to change. Workload authorization grants, a beta feature of self-hosted Claude Managed Agents, let your server obtain an OAuth access token for each agent in place of a token that you supply. For them, the MCP server is declared on the agent itself, not on the session. The declaration carries the server's toolset and its exact URL, and it has no `auth` field.

This is the agent developer's job, and it doesn't carry over between agents. If three agents call the same MCP server, each of the three goes through the setup.